**Q: Our chat widget displays whatever is at index 0 of the content list, and with Claude Sonnet 5.5 it sometimes shows nothing. Did the model return an empty reply?**

More likely index 0 is a `thinking` block. A Claude Sonnet 5.5 response doesn't have to begin with text. With adaptive thinking, it can open with a `thinking` block whose `thinking` field is empty under the default `display: "omitted"`. With `between_tools`, the setting for running without up-front thinking, it can open with a progress-update `thinking` block, which carries a summary of a note about the model's work.

Stop relying on position. Go through all the content blocks, branch on each one's type, and take the reply from the `text` blocks.